During a screen-shared pairing session, Aiko wants to show a new teammate what information a server login carries. Her usual habit is to print the stored token and trim it before pasting anything into the team chat.

With the MCP Inspector's `mcpdo` command, she can skip the trimming. `mcpdo auth/show <url>` takes a server URL and prints the decoded access-token claims, which are the statements encoded inside the token. It never prints the token itself.

```bash
mcpdo auth/show https://api.example/mcp
```

This differs from the web client's Connection Info panel and the TUI's **Auth** tab, both of which display the access token. For Aiko's purpose, `mcpdo auth/show` gives her teammate the claims to read while the token stays out of the output.